A spend limit in linked billing, the beta Claude Console feature that bills an organization for Claude usage in a third-party app, is not exact. The request that crosses the limit is still served, and calls that are already running finish, so the total can land a little above the limit. Usage toward the limit is counted at list price and includes tokens and web searches. The amount counted can differ from the amount on the organization's invoice.